`original_width` and `original_height`, two arguments of the Python helper `to_relative_coordinates`, take the dimensions of the image you uploaded to the Claude API. Do not pass the resized dimensions: the helper derives them by calling `resized_size`, a companion function in your code that computes the size Claude resizes an image to. The output is Claude's pixel coordinate expressed as relative coordinates in [0, 1].

```python
def to_relative_coordinates(
    x: float,
    y: float,
    original_width: int,
    original_height: int,
    max_edge: int = 1568,
    max_tokens: int = 1568,
) -> tuple[float, float]:
    resized_w, resized_h = resized_size(
        original_width, original_height, max_edge, max_tokens
    )
    return (x / resized_w, y / resized_h)
```

The defaults suit standard-tier models; use `max_edge=2576` and `max_tokens=4784` for the high-resolution tier.